**Q: We're comparing model vendors ourselves. How did Thomson Reuters end up choosing Claude?**

Thomson Reuters selected Claude after extensive evaluation against two kinds of benchmarks, automated ones and human expert ones, according to Anthropic's case study. Its decision to deploy Claude in Amazon Bedrock came from three key factors. The first was Anthropic's focus on safety, which aligned with Thomson Reuters' values. The second was that Claude consistently met the company's rigorous standards. The third was the set of significant enterprise advantages that came from deploying in Amazon Bedrock.